**How to bill Amazon Bedrock usage per developer through Claude apps gateway**

These steps extend the example AWS deployment of Claude apps gateway (a working example, not a supported production deployment). The gateway must run Claude Code v2.1.281 or later.

1. Create a second IAM role that holds the Bedrock permissions and trusts the gateway's principal, then grant that principal `sts:AssumeRole` on it. The role may also live in another AWS account. In Terraform, where `aws_iam_role.task` is the ECS task role and `aws_iam_role_policy.bedrock_invoke` is its Bedrock policy, this takes three resources:

```hcl
resource "aws_iam_role" "bedrock_user" {
  name = "claude-gateway-bedrock-user"
  assume_role_policy = jsonencode({
    Version = "2012-10-17"
    Statement = [{ Effect = "Allow", Action = "sts:AssumeRole", Principal = { AWS = aws_iam_role.task.arn } }]
  })
}
resource "aws_iam_role_policy" "bedrock_user_invoke" {
  role   = aws_iam_role.bedrock_user.id
  policy = aws_iam_role_policy.bedrock_invoke.policy
}
resource "aws_iam_role_policy" "task_assume_bedrock_user" {
  role   = aws_iam_role.task.id
  policy = jsonencode({
    Version = "2012-10-17"
    Statement = [{ Effect = "Allow", Action = "sts:AssumeRole", Resource = aws_iam_role.bedrock_user.arn }]
  })
}
```

2. On the gateway's Bedrock upstream, set `assume_role` with `session_name: email`.

3. Check the network. The gateway calls STS at request time, so its private subnets must reach `sts.<region>.amazonaws.com`. A NAT gateway gives that path, as does an STS interface VPC endpoint that answers for that hostname. Expect one STS call per active developer per hour on each gateway replica.

4. Turn on a billing export that includes IAM principal data, which AWS calls IAM principal cost allocation. Without such an export you can't see spend per principal.

Once this is running, the gateway assumes the role once per developer per hour, names the session after the developer's email, and signs that developer's requests with the resulting credentials. AWS sees them as coming from `arn:aws:sts::<account>:assumed-role/<role>/<email>`.